To have a Telegram or Discord channel available in every project, select **Install for you (user scope)** when Claude Code asks during installation, then wait for the message `Plugin is now active.`, which tells you the install has finished. A channel is a research preview plugin, dependent on Bun, whose MCP server forwards messages into your open session. The panel with that option appears after you enter `/plugin install discord@claude-plugins-official` for Discord, or `/plugin install telegram@claude-plugins-official` for Telegram, at the Claude Code prompt.